"Where do I actually send this?" A developer at a furniture manufacturer has been told to request Anthropic's approval for an internal parts-catalog assistant on Claude Models on Google Cloud (Anthropic managed), and has been hunting for an email address.

Applications for Enterprise Frontier Safeguards (EFS, in beta) go through the Verification Portal, Anthropic's site for applying to programs. It handles EFS for Claude Platform, Claude Platform on AWS and Claude Models on Google Cloud (Anthropic managed).

Getting the form accepted proves little, because the portal can take an application from an organization that can't use what it asked for. The developer should check the limits first. EFS is for internal use unless Anthropic approves offering it to customers, it is unavailable with HIPAA readiness turned on or to organizations that process protected health information, and it can't be combined with some Anthropic access programs.